While a flat-hunting assistant on Claude Sonnet 5.5 queries rental listings, the tenant types "ground floor only." The app relays that sentence in a system message after the results, and Claude ignores it.

After tool results, Claude Sonnet 5.5 and Claude Haiku 5.5 can treat a user's words in a system message as a prompt injection. On the Claude API, the tenant's words belong in the user message that carries the results, as a text block after the last `tool_result`, added before the message is sent:

```json
{
  "role": "user",
  "content": [
    { "type": "tool_result", "tool_use_id": "toolu_01", "content": "14 listings" },
    { "type": "text", "text": "Ground floor only." }
  ]
}
```

An updated value from the operator, such as a new agency fee, can go in a system message instead. If the turn used programmatic tool calling or left a server tool without a result, the text waits for the next user message.